Weeks to months may pass before a team can tell whether a feature keeps users around, brings in upgrades, expansion or new revenue, changes NPS or satisfaction, lowers the number of support tickets, or wins more deals against competitors. Anthropic's product-management plugin treats these slow-developing measures as one group: retention impact, revenue impact, NPS / satisfaction change, support ticket reduction and competitive win rate. Its write-spec skill labels them lagging indicators.